Plant data is hard to join because there is no single database behind it. Five to eight separate systems, purchased by different departments at different points in time, each label the same physical item in their own way. That situation is the starting premise of the file that Claude is told to load before any join in the Claude for Manufacturing plugin: `join-keys.md`, a reference belonging to the plugin's `data-consolidate` skill in anthropics/claude-plugins-official.